The translation kickoff prompt (04) of the Claude Code Migration Kit lists four prerequisites for Step 3, the translation step. The first is an amended RULEBOOK.md, the rulebook every agent reads. The second is a complete inventory. The third is a manifest at `migration/manifest.tsv` that maps each source path to a target path according to the rulebook's naming rules. The fourth is a copy of `templates/settings.json` placed in the target repo as `.claude/settings.json`, so that the banned commands actually deny.